**Which streaming event calls for which action**

Three moments matter to code that rebuilds a tool call's arguments from a Claude Messages API stream: the tool block opening, each fragment arriving, and the block closing. At the opening (`content_block_start` whose type is `"tool_use"`), the code sets `input_json = ""`. For each fragment (`content_block_delta` whose type is `"input_json_delta"`), it runs `input_json += event.delta.partial_json`. At the close (`content_block_stop`), it parses the string and handles the case where the text is not valid JSON. These actions together are called the accumulation contract, and they serve standard and fine-grained tool streaming alike.